An accidental edit to an engineer's base CAD model can't be undone by running variant generation again, since the input that run depends on would no longer exist, and the engineer still needs that model for later work. The protection is to leave the base untouched: each variant goes into a new document or a clearly named configuration, and Claude announces each one and its document reference on completion. Anthropic's Claude for Manufacturing plugin sets this rule in its design-space-explore skill.